DataGrail is a plugin listed in the Claude marketplace on claude.com. Its listing carries the tagline "Secure, production-ready AI orchestration for privacy" and offers an "Add to Claude" link for adding the plugin to Claude. The listing presents DataGrail as a way to automate privacy operations tasks through agentic workflows within Claude, and it names the tools that the plugin provides.